# Reference: How the Zoho Show Plugin's Tool Names Are Organized

The Zoho Show plugin for Claude, which works with presentation decks, has 24 tools on its marketplace listing. Their names follow a regular pattern. `createPresentation` stands alone, while the other 23 begin with `createSdkPresentation` and continue with a group word.

| Group | Name begins with | Tools |
|---|---|---|
| No group | `createPresentation` (complete name) | 1 |
| Anchoring | `createSdkPresentationAnchoring` | 5 |
| Data | `createSdkPresentationData` | 3 |
| Slide | `createSdkPresentationSlide` | 15 |

## Anchoring group

Five tools belong here, and they differ only in their final word:

```
createSdkPresentationAnchoringAlign
createSdkPresentationAnchoringDistribute
createSdkPresentationAnchoringFeasibility
createSdkPresentationAnchoringSnap
createSdkPresentationAnchoringStatus
```

## Data group

This is the smallest of the three groups. Two of its names end in Update, one of them marked as a batch version, and the third ends in Validate:

```
createSdkPresentationDataBatchUpdate
createSdkPresentationDataUpdate
createSdkPresentationDataValidate
```

## Slide group

With 15 tools, the Slide group holds more than half of the plugin's list. Many of its names add a second level that identifies the kind of slide content involved. The two slide text tools show the pattern, with Text followed by an operation word, either Edit or Style:

```
createSdkPresentationSlideTextEdit
createSdkPresentationSlideTextStyle
```

Adding the standalone tool to the three groups (1 + 5 + 3 + 15) gives the full count of 24 tools for the Zoho Show plugin.